Neurons with a high percentage of mitochondrial counts show how some cell types naturally have extreme quality control values. Data like this is a candidate for more permissive filtering, meaning a higher MAD (Median Absolute Deviation) threshold that keeps more cells. Two other conditions point the same way: a study aimed at rare cell populations, and a dataset of high technical quality. All three are listed in `scverse_qc_guidelines.md`, a reference of the single-cell-rna-qc skill in the bio-research plugin from Anthropic's knowledge-work-plugins repository.